**Q: My little side project just shows a signed-in person their own past Zoom Phone calls. Nothing fancy, no other users. What classic scope fits, and what can I call with it?**

A: The match is `phone_call_log:read`. The Zoom plugin's classic OAuth scopes reference in `anthropics/knowledge-work-plugins` describes it as "View your call history information," meaning the user's own history. Five APIs are associated with it: Get user's call history, Get user's call logs, Get call element, Get call history detail and Get call log details. All five retrieve data. The APIs that delete a user's call log or call history are listed under other scopes, such as `phone_call_log:write`, and not under `phone_call_log:read`.